A lawyer, not Claude, decides whether to accept lower-confidence sources in Anthropic's employment-legal plugin. So if a query to the configured legal research tool brings back little or nothing for a jurisdiction and purpose, Claude is instructed to report the result, stop, and ask before turning to web search or model knowledge. The choices it presents are broadening the query, trying another research tool, searching the web with results tagged `[web search — verify]`, or flagging the point as unverified and stopping. The worker-classification skill calls this rule "No silent supplement".